**Can I call my service account "CI Deploy Bot"? And what happens if a teammate already took the name?**

That name doesn't fit the format. On the Claude API's beta endpoint `POST /v1/organizations/service_accounts`, `name` is a slug identifier made of lowercase letters, digits and hyphens, from 1 to 255 characters long. Capitals and spaces fall outside that, so use something like this:

```json
{
  "name": "ci-deploy-bot"
}
```

The name must be unique within your organization, and submitting one that already exists returns HTTP 409. It is also the only required body parameter, as `description` and `organization_role` are both optional.